**Am I right that the Tripadvisor plugin for Claude only pulls reviews? I'd want prices and availability too.**

No, it covers more than reviews. The marketplace listing for the Tripadvisor plugin says that it has functions to search for hotels in an area and to retrieve several kinds of information about them: hotel details, photos, reviews, review ratings, availability, pricing, and nearby points of interest. Both of the things you want, pricing and availability, are on that list. The nearby points of interest add information about what is around a hotel, in addition to the property itself.